**Which environment variables do I need before the Anthropic Rust SDK picks up a workload identity by itself?**

Three have to be set:

- `ANTHROPIC_FEDERATION_RULE_ID`
- `ANTHROPIC_ORGANIZATION_ID`
- either `ANTHROPIC_IDENTITY_TOKEN_FILE` or `ANTHROPIC_IDENTITY_TOKEN`

With those present, the builder's `build` method can use a workload identity, the credential type `credentials::WorkloadIdentity`. It is the second step of the SDK's credential search, so a profile named by `ANTHROPIC_PROFILE` takes priority, and the active profile comes after it.

The search happens only when `ANTHROPIC_API_KEY` and `ANTHROPIC_AUTH_TOKEN` are both unset. A credential on the builder, or an `authorization`, `api-key` or `x-api-key` header from `default_header` or `ANTHROPIC_CUSTOM_HEADERS`, also skips it.